A support engineer gets a bug report about her team's Claude Code mod: after a colleague pressed Esc, the mod's calls started coming back with `the session was stopped and nobody has sent input since`. She suspects a crash.

Nothing crashed. In the Claude Code mods API, that reason in a result or an error means the user stopped a running turn, such as with Esc or **Stop**. From the interruption onward, a mod's calls that start new work in the session are refused. The refusal lasts until the user's next input, for instance a message typed at the prompt.

She should also ask which version the colleague runs. Apart from `$.prompt.submit` and `$.command.run`, this handling of calls and background work after an interruption requires Claude Code v2.1.304 or later. To recover, the mod keeps the refused call's arguments and makes the call again from a `turn.complete` hook.